When code reads key material from a file and sends it to the Claude Tag API (beta, Claude Enterprise organizations only), the content has to stay within 65,536 bytes. Anything bigger gets a `400` response that has no error code. Two secret fields of Claude Tag Bundle credentials share this ceiling. For the `gcp_service_account_key` type the field is `key`, and for the `oauth2_jwt_bearer` type it's `private_key`, filled in Python with an expression such as:

```python
"private_key": Path("private-key.pem").read_text(),
```